An online shop's operations lead, Oskar, asks an assistant to import forty thousand product listings through a Model Context Protocol (MCP) server. The import takes most of an hour, and he gets no sign of how far it has come.

The developer of that server should look at MCP Tasks, the extension that returns a durable task handle instead of blocking. It fits long-running operations that take minutes or hours, including CI pipelines, batch data processing and model training jobs. It also fits batch operations over many items, such as bulk imports and mass updates, where partial progress is meaningful.

For Oskar's import, the server creates a task and attaches optional status messages that report how the batch is advancing. The client polls `tasks/get` with the `taskId`, shows him the progress while the status is `working`, and delivers the result at `completed`.